DoorDash's Andy Fang said on "Office Hours with Boris Cherny" that it pays off to invest upfront in setting up a codebase to be agent friendly. He gave one successful example: a DoorDash tech lead wrote down the architectural principles he cared about for a particular codebase, a couple dozen of them and maybe 50-plus, in markdown files inside the GitHub repository. The principles could then be referenced while the agent was coding, which Fang called "super helpful."